# The setup-zoom-mcp Skill in the Zoom Plugin

Anthropic's knowledge-work-plugins repository on GitHub includes a partner-built Zoom plugin, which is a Claude plugin for planning, building, and debugging Zoom integrations. One of its skills is setup-zoom-mcp, defined in `partner-built/zoom-plugin/skills/setup-zoom-mcp/SKILL.md`. The skill has two stated jobs: deciding when Zoom MCP is the right fit, and producing a safe setup plan for Claude.

MCP stands for Model Context Protocol. The plugin bundles Zoom MCP connectors, which are defined in its `.mcp.json` file. The other option that the skill weighs is the REST API. The skill's description names three situations in which it should be used: planning AI workflows over Zoom data, deciding between MCP and REST, and defining a hybrid MCP architecture. Its central question is whether MCP alone will serve, or whether the workflow needs a hybrid REST API + MCP architecture that uses both.

The skill's workflow opens with classification. Before any design choice is made, the first step tells Claude to determine whether the goal is deterministic automation, AI tool orchestration, or a hybrid of those two. The steps about MCP and REST come only after that determination.

Two other skills are listed as related to setup-zoom-mcp: design-mcp-workflow and choose-zoom-approach. A note at the top of the skill file also directs readers to CONNECTORS.md in two cases, namely when they meet unfamiliar placeholders and when they need to check which tools are connected.